# Acceptance criteria: a request router for ZDR and 30-day traffic

**Story.** As a platform team serving Claude to end customers, we need one router to handle both those eligible for zero data retention (ZDR) and those on 30-day retention, each group in its own workspace.

**Workspace selection**

- The router chooses the workspace per request, using our recorded eligibility results.
- On the Claude API, it holds a credential for each workspace it uses, such as a service account's federated token.
- On Claude Platform on AWS or Claude Models on Google Cloud (Anthropic managed), it names the workspace in each request instead.
- Before the router changes workspaces, we list the resources scoped to a workspace, because some of them can't be reached from the new one.

**User profile handling**

An eligible end customer is marked by updating `policy_attestations` on their user profile with the `platform-efs-attestation-2026-11-05` beta.

- The marking step confirms success by finding the mark in the update response's `policy_attestations`.
- Any later lookup retrieves the profile with that same beta header.
- Every request for a marked end customer carries the user profile's ID.

**Marking failures**

- Given a `503`, Anthropic was unable to check our access, and the step tries again.
- Given a `403`, the step alerts an engineer, who first checks whether the credential has the developer role or higher.
- If the role is sufficient, the `403` means our organization can't mark end customers. The engineer verifies that we accepted the Platform Zero Data Retention terms and that the credential comes from the organization that serves our end customers.